In sign-up from your connector (beta), an open connector review request lasts only as long as no change to the OAuth app starts a review of the app. Once a change does start an app review, the request is canceled. The app in question is the OAuth app that your live server uses, not your test app. Sign-up from your connector is the feature that offers **Continue with Claude** in a dialog box to people who add your connector. To recover, wait for the app's review to end and then request the connector review again.